**Q: I saved the file IDs from a Claude Skills run, planning to fetch the files whenever I got round to it. I thought they stayed on the server for good, but now I see `Error retrieving file: File not found`. What happened?**

You can't count on them staying. The Claude Cookbook's "Introduction to Claude Skills" (October 2025, Python, Skills in beta) warns that files generated by skills may have a limited lifetime on Anthropic's servers, so download them immediately after creation.

Two other things are worth checking for this error. Make sure the `file_id`, the identifier of the generated file, was correctly extracted from the response. Also verify that the Files API beta, `files-api-2025-04-14`, is in your `betas` list:

```python
betas=["code-execution-2025-08-25", "files-api-2025-04-14", "skills-2025-10-02"]
```